A score of 80% or higher across 12 questions is what a learner must reach to finish the Claude Academy course Teaching AI Fluency with a pass. Those two numbers, the 12-question length and the 80% threshold, describe the course's final quiz. Any result below 80% falls short of the passing mark, and the completion badge is awarded only after a pass.